**Bug postmortem: a 400 from the Claude API after the first tool result**

**Setting.** A Python SDK agent on `claude-opus-5-6` used adaptive thinking and a `get_record` lookup tool. Its helper `send()` called `client.messages.create` with the shared `messages` list and returned the response.

**What happened.** The first request succeeded and returned a thinking block followed by a tool call. The second request, which carried the tool result, failed with a 400 error.

**Root cause.** To keep its history short, the agent rebuilt each assistant message by hand and trimmed the thinking text. The Claude API answers with a 400 when a tool loop edits or rebuilds thinking blocks. They have to go back unchanged.

**Background.** All the requests in one tool loop make up a single assistant turn. In Anthropic's inventory example, three requests (a product lookup, a supplier lookup and the answer) form that turn. Within it, `claude-opus-5-6` thinks again after every tool result, a behavior called interleaved thinking.

**Fix.** The loop now appends `response.content` whole, ahead of the results. `RECORDS` is a dict that maps IDs to record strings.

```python
while True:
    response = send()
    messages.append({"role": "assistant", "content": response.content})
    if response.stop_reason != "tool_use":
        break
    results = [
        {
            "type": "tool_result",
            "tool_use_id": block.id,
            "content": RECORDS.get(str(block.input["id"]), "Not found"),
        }
        for block in response.content
        if block.type == "tool_use"
    ]
    messages.append({"role": "user", "content": results})
```

Any stop reason other than `"tool_use"` ends the loop. Otherwise each `tool_use` block gets its own `tool_result`, linked by `tool_use_id`, and all of them go into one user message before the next request.